**Q: `--cloud` and `/teleport` both get refused in my terminal. I assumed HIPAA orgs simply never get cloud features. True?**

That depends on which configuration your Claude Enterprise organization has. With the HIPAA configuration applied, Claude Code refuses `--cloud`, `/teleport`, and Remote Control while cloud sessions and Remote Control are off.

Once the unified HIPAA configuration is applied, an Owner can turn those features on; applying it doesn't enable them by itself. Under the earlier HIPAA configuration, for Claude Code (local mode) and Cowork (local mode), cloud sessions and Remote Control aren't available. An Owner can check which applies at **Organization settings > Data and privacy**: a **Unified HIPAA configuration** row with a check mark and no button means the unified one is in place.